**What does a single memory store look like in the list response? I need to write a parser.**

The example 200 response for the Claude API's beta List Memory Stores endpoint (`GET /v1/memory_stores`) shows this object inside the `data` array:

```json
{
  "id": "memstore_01Wf3kQ8tZxB2mVr7HcJ4aNd",
  "archived_at": null,
  "created_at": "2026-03-15T10:00:00Z",
  "description": "Per-user preferences and project context.",
  "metadata": {},
  "name": "User Preferences",
  "type": "memory_store",
  "updated_at": "2026-03-15T10:00:00Z"
}
```

That makes eight fields: `id`, `archived_at`, `created_at`, `description`, `metadata`, `name`, `type` and `updated_at`. In this sample the `type` value is `"memory_store"`, `metadata` is an empty object, and `archived_at` is `null`, so your parser should accept a null there.